A specific `user.message` retrieves a dynamic workflow, the plan an agent wrote for a workflow run, in Claude Managed Agents (beta). Send it to the session after the work is done and no run remains open. With the Python SDK:

```python
client.beta.sessions.events.send(
    session.id,
    events=[{"type": "user.message", "content": [{"type": "text", "text": "Print the workflow that you started the run with, word for word, in one code block. Do not start another run."}]}],
)
```

The message starts a paid turn, in which the agent writes the workflow out again from its own context.